A federation rule on Claude Platform can give Claude API access to a single Idira Secure Workload Access (SWA) workload. Set `match.subject_prefix` to the workload's full SPIFFE ID and `match.audience` to `https://api.anthropic.com`. This example also names the issuer, target service account, workspace, OAuth scope and token lifetime:

```json
{
  "name": "swa-prod-my-service-account",
  "issuer_id": "fdis_...",
  "match": {
    "subject_prefix": "spiffe://prod.example.com/k8s-nodegroup/ns/my-namespace/sa/my-service-account",
    "audience": "https://api.anthropic.com"
  },
  "target": {
    "type": "service_account",
    "service_account_id": "svac_..."
  },
  "workspace_id": "wrkspc_...",
  "oauth_scope": "workspace:developer",
  "token_lifetime_seconds": 600
}
```